**Q: I build mostly for phones, and I assumed the Mapbox plugin in the Claude marketplace only covers web maps. Is that right?**

No, mobile is covered too. The Mapbox plugin, made by Mapbox and listed in the Claude plugin marketplace on claude.com, includes patterns for four targets: web, iOS, Android, and AI agent frameworks. Both major phone platforms are named in its listing, so web is one target among several.

Those patterns are one of three things that the listing says the plugin includes. The other two are geospatial tools, which deal with geographic and location data, and style management. The plugin as a whole consists of Mapbox skills and MCP (Model Context Protocol) servers for building location-aware applications with AI.